**I assumed that signing the BAA blankets everything in the Claude API, new releases included. A coworker says there are gaps. Who's right?**

Your coworker is. Features in beta are generally not covered under the Business Associate Agreement (BAA) that underlies HIPAA readiness. The exception is a beta feature that is explicitly listed as eligible in Anthropic's data retention feature eligibility table. Flagged content and legal holds are another gap, because HIPAA readiness does not cover them.

Before you send protected health information (PHI) through a beta feature, check that table, the HIPAA Implementation Guide, and your signed BAA, which is the official source of truth for coverage. A request that succeeds isn't proof that the feature is covered.